**A teammate told me the model list for Managed Agents async tools is the same everywhere, so 14 on AWS too. Right?**

Your teammate has the Claude API count. On Claude Platform on AWS, the async tools beta in Claude Managed Agents (where the agent keeps working while its tool calls run) covers 11 models:

- Claude Fable 5.2, Claude Fable 5.1, and Claude Fable 5
- Claude Opus 5.6, Claude Opus 5.5, Claude Opus 5, and Claude Opus 4.8
- Claude Sonnet 5.6, Claude Sonnet 5.5, and Claude Sonnet 5
- Claude Haiku 5.5

The figure of 14 belongs to the Claude API and Claude Models on Google Cloud (Anthropic managed). Their list holds these 11 plus Claude Mythos 5.2, Claude Mythos 5.1, and Claude Mythos 5.